# Worked example: following one MCP extension from prototype to first update

Suppose a working group wants to add an optional capability to the Model Context Protocol (MCP). This hypothetical walk-through applies SEP-2133, the Final-status extensions proposal created on 2025-01-21, which is a historical record; the current specification holds the authoritative requirements. A SEP is an MCP proposal document.

**Prototype.** No SEP has been submitted yet, which is no obstacle: any maintainer MAY create an experimental extension repository before submission or while the SEP is in draft. A maintainer creates it in the official modelcontextprotocol GitHub org with the `experimental-ext-` prefix, the pattern seen in `experimental-ext-interceptors`.

**Label.** The group states in the README that the work is experimental and non-official, since the repository MUST make that clear to avoid confusion with official extensions. When it publishes a package, the name MUST also show the experimental status.

**Propose.** The group refines the idea in its own discussions, as SHOULD happen before submission. Review cannot start until at least one reference implementation exists in an official SDK, so the group builds one. The Core Maintainers then review the Extensions Track SEP, the type used for extensions, and make the final call on official inclusion.

**Link.** A related page of the core specification MAY point to the accepted extension. It MUST present it as optional and SHOULD link rather than copy text. SEP-2133 also planned a page, modelcontextprotocol.io/extensions, with links to extension specifications.

**Update.** A change is needed later. The extension repository maintainers review it, coordinating through the working group as they SHOULD, with no further Core Maintainer review. It can be deployed at any time, independently of the core protocol, but MUST account for backwards compatibility.